After entering `https://cma.example.com/` as a redirect URI on the terminal-login application, an administrator setting up the browser console of a self-hosted Claude Managed Agents server has a second value to enter in the identity provider. This time the trailing slash is dropped, leaving `https://cma.example.com`. That shorter form is the server's origin, and the application has to allow it for cross-origin requests, known as CORS.